Two AWS accounts exist at a small knitting-pattern studio: a sandbox where a developer experiments, and the account that hosts the studio's Claude organization. Filling in a key policy, she wonders which number to use and which part keeps her own side in charge of the key.

The sample policy for a customer-managed encryption key (CMEK) on Claude Platform on AWS handles the second question in its first statement:

```json
{
  "Sid": "AccountRootAdmin",
  "Effect": "Allow",
  "Principal": {
    "AWS": "arn:aws:iam::<AWS_ACCOUNT_ID>:root"
  },
  "Action": "kms:*",
  "Resource": "*"
}
```

It allows `kms:*` to the account's root principal and has no `Condition` block, unlike the two statements for Anthropic's service principal.

As for the number, every `<AWS_ACCOUNT_ID>` in the policy, here and inside the `aws:SourceArn` values, becomes the ID of the AWS account that hosts the organization. Her sandbox account's ID isn't used.